# How to Give Claude Your Company's Design System in Claude Desktop on 3P

In Claude Desktop on 3P (third-party mode), a design system is a set of colors, fonts, and components captured once, which Claude applies to new decks and designs. These steps deliver one as a plugin.

**1. Turn on the prerequisites.** Set `artifactsEnabled` so that users can open and change designs and decks, then set `artifactsDesignEnabled`, `artifactsSlidesEnabled`, or both so that they can make new ones. All three booleans date from version 4.16336.0. Neither design-system key has any effect until this step is done.

**2. Allow design systems.** The boolean `artifactsDesignSystemsEnabled` ("Allow design systems") has been available since version 19.9903.0.

**3. List the plugins.** `artifactsDesignSystemPlugins` ("Design systems", since version 5.11492.0) is a string array of `name@marketplace` entries for use in Design and Slides. The first entry is the default. The plugin and marketplace names below are placeholders.

```json
{
  "artifactsEnabled": true,
  "artifactsDesignEnabled": true,
  "artifactsSlidesEnabled": true,
  "artifactsDesignSystemsEnabled": true,
  "artifactsDesignSystemPlugins": [
    "brand-kit@company-plugins",
    "events-kit@company-plugins"
  ]
}
```

Here `brand-kit` is the default.

**4. Add and pin the marketplace.** Each plugin's marketplace must be added to Plugin marketplaces and pinned there, or the plugin is not offered. Pinning depends on the marketplace type:

- For a Git marketplace, set `ref` to a full commit SHA.
- For a `url` marketplace, supply `manifestSha256` and put the archive's `sha256` in its `marketplace.json`. This requirement is lifted when your gateway's or bootstrap server's origin serves the marketplace.

**5. Check where the plugin lives.** A plugin kept in another repository is never offered.